An airline catering company on Claude Enterprise already has a key for a reporting tool that pulls organization data, including the network ranges allowed to reach Claude. A developer hopes to reuse it for a new job that adds each kitchen's network as sites open.

The existing Enterprise Admin API key has `read:org_audit`, which won't do. For the beta IP allowlist endpoint of the Claude Admin API, the scopes work like this:

| Scope | What it allows |
| --- | --- |
| `read:ip_allowlist` | Read the list |
| `write:ip_allowlist` | Read and replace the list |
| `read:org_audit` | Read the list and other organization data |

Only `write:ip_allowlist` permits a replacement. It also covers reading, so one scope handles the job's read and its write. The primary owner creates that key in claude.ai, in the organization whose list the job manages.